**Does `serverCommand` do prefix matching?**

I assumed a Claude Code allowlist entry would match any launch of the same package. A teammate added one flag and the MCP server stopped loading. Bug?

That's the intended behavior. A `serverCommand` entry in Claude Code's `allowedMcpServers` or `deniedMcpServers` list has to equal the server's configured command exactly, with every argument present and in the same order. Take this entry:

```json
{ "serverCommand": ["npx", "-y", "@modelcontextprotocol/server-filesystem", "."] }
```

It matches neither of these:

```json
["npx", "@modelcontextprotocol/server-filesystem", "."]
["npx", "-y", "@modelcontextprotocol/server-filesystem", ".", "--flag"]
```

The first omits `-y`, and the second appends an argument. Your teammate's flag produced the second case, so the server's command and your entry need to list identical arguments before they match.